# Administrator questions about the remote Microsoft 365 connector

These answers cover the Microsoft 365 connector that Anthropic hosts for Claude Desktop on 3P.

**Which tokens does Anthropic's service see, and for how long?**
Every request from Claude Desktop includes a delegated access token for the signed-in user. The service trades it, on-behalf-of that user, for a short-lived Microsoft Graph token. The server keeps neither one past the end of the request.

**Where is the refresh token kept?**
It is stored encrypted on the user's device. Anthropic never holds it, and Anthropic never holds your tenant's client secrets either.

**Setup shows `Client application is not authorized for this resource`. What should we change?**
This message means that Anthropic's allowlist update is still pending. Wait for confirmation that the allowlist has been updated.

**Setup shows `AADSTS65001`. Is that the same problem?**
No. `AADSTS65001` (admin consent required) means an admin consent step was missed or left incomplete, for example consenting the Anthropic connector app into your Microsoft Entra tenant. An administrator resolves it by completing consent. Tenant-wide consent to that app also approves its write scopes for every user, so revoke them afterward if that is not what you want.

**How do we require assignment, so that only administrators can consent and only assigned users get a token?**
In the Microsoft Entra admin center, open **Enterprise applications**, then **M365 MCP Server for Claude**. Add users and groups under **Users and groups** first. After that, set **Assignment required?** to **Yes** under **Properties**.

**Do read-only users need to be assigned?**
Yes. The list must cover everyone who uses the connector in Claude Desktop or claude.ai, including people who never take a write action.